A mistyped user profile ID and an organization that isn't enabled for enrollment links produce the same status when you ask the Claude API for a Verification Portal link. Begin troubleshooting with the ID you placed in the request path. If it's correct, consider whether link creation is enabled for your organization. The shared result is a `404` from `POST /v1/user_profiles/{id}/action_urls`.